**Q: Our Claude API code sends a `thinking` setting with each request. Will a lower-priced model just accept it?**

Don't count on it. A cheaper Claude model tier may reject the `thinking` configuration that your current code sends. Before switching, confirm which parameters and which effort levels the target tier supports, and include `thinking` in that check. Support for `effort` differs by model too: the default and the supported range vary, and a tier may have no `effort` support at all, in which case you evaluate it at its single default. After confirming support, reset effort to the target tier's default and run your eval on the new configuration.